**A solo developer looks for the settings page**

A freelance developer is building a crossword-clue generator that calls the Claude API. She wants to add a collaborator, so she opens claude.ai and hunts for team settings there. Her project belongs to a different kind of organization.

Building with the Claude API is the job of a Claude Console organization. Its administrator manages it in the Claude Console, at platform.claude.com/settings/organization. The Organization settings in claude.ai manage the other kind, a Claude Enterprise organization, which is for using Claude apps.

She also has no company-wide structure above her project, and none is required. A Claude Console organization can stand alone with no parent. It can also be one of the linked organizations held by a parent organization, which a company with Claude Enterprise normally has.